**Priority as a hidden setting of Claude Tag read-only entries**

A domain entry's own priority changes where that allow or block rule falls in the order of precedence. That order is the sequence that Agent Proxy follows in an Anthropic-hosted environment: Bundles on the Slack channel, then on the workspace, then on Slack defaults, then those attached more widely. The Claude Tag API can't set this priority and doesn't show it, and an entry that has one is read-only. Access to the API, which is in beta, is limited to Claude Enterprise organizations.